**Telling which button has the focus in a Claude Code mod's pane**

Inverse video is the sign that shows which button the keyboard is on in a Claude Code mod's pane, the sidebar or framed region where the mod draws its interface. Among several buttons, the inverted one is the `Button` element that currently holds the focus, and so it is the control that the user can use. Tab moves the user to other controls. A button drawn with `plain: true`, which has no brackets, is inverted in the same way when focused.